`--model` is the Claude Code flag that developers must pass when Claude apps gateway pins their team to team-specific model ids for per-team Amazon Bedrock billing. A member of a group limited to `platform-claude-opus-4-8` starts a session like this:

```
claude --model platform-claude-opus-4-8
```

Without the flag, the session runs the default model, and the gateway refuses it for that developer. Administrators who set up pinning should tell each team which id to use.